Clearing one of a Claude Tag Bundle's GitHub repository lists, either the write-access list or the read-only list, takes an explicit value: null or an empty list. Keeping a list as it stands takes the opposite step, which is to leave it out of the request altogether. These rules belong to Update Bundle Repositories, the beta Claude API endpoint at `POST /v1/organizations/claude_tag/bundles/{bundle_id}/repositories` that replaces the repositories a Bundle grants Claude access to.